**Q: Zoom API: 400 vs 409, what causes each?**

According to the common-errors reference in the partner-built Zoom plugin from Anthropic's `knowledge-work-plugins` repository, the two statuses have different causes. A `400 Bad Request` means the request is invalid, commonly because required fields are missing, the JSON is invalid, or validation failed; the fix is to check the request body format and the required fields. A `409 Conflict` is a resource conflict, commonly an email that already exists or a duplicate operation. For a 409, the reference's solution is to use unique identifiers.